Two Bedrock routes, using different APIs, reach the same 17 models with control over how many tokens a response uses. The shared set is Claude Haiku 5.5; Claude Sonnet 4.6, 5, 5.5 and 5.6; Claude Opus 4.5, 4.6, 4.7, 4.8, 5, 5.5 and 5.6; Claude Mythos 5.1 and 5.2; and Claude Fable 5, 5.1 and 5.2. One route is effort in Managed Agents on Amazon Bedrock, and the other is effort in the Messages API on Amazon Bedrock (bedrock-runtime).